Programmers ask an editor plugin about JavaScript libraries that change every few months, and its developer wants a footer telling users how current the selected Claude model's knowledge is. His draft uses each model's release date.

The better figure is the reliable knowledge cutoff, meaning the date through which a model's knowledge is most extensive and reliable. It can differ from the release date: Claude Haiku 5.5 was released on October 7, 2026, yet its cutoff is June 2026.

| Model | Reliable knowledge cutoff |
| :-- | :-- |
| Claude Opus 5.6 | October 2026 |
| Claude Sonnet 5.6 | October 2026 |
| Claude Fable 5.2 | June 2026 |
| Claude Haiku 5.5 | June 2026 |

Price is no guide here. Claude Fable 5.2 costs the most of the four, but Claude Opus 5.6 and Claude Sonnet 5.6 have the later cutoff.